Ski season is over, so a mountain resort no longer needs an agent writing a snow report every dawn. The job has to return in winter, and a freak spring storm might call for a one-off report before then.

The daily job is a scheduled deployment in Claude Managed Agents (beta), which runs an agent on a cron schedule. PauseDeployment suits the off-season:

```
POST /v1/deployments/{deployment_id}/pause
anthropic-beta: managed-agents-2026-04-01
```

Pausing suppresses the scheduled triggers and is reversible through `POST /v1/deployments/{deployment_id}/unpause`. Manual runs remain allowed during the pause, so the storm report can still be started with `POST /v1/deployments/{deployment_id}/run`. Archiving would be the wrong tool, since it is terminal and leaves the deployment immutable. In the Python and TypeScript SDKs, the method is `client.beta.deployments.pause`.